**Who sets the thinking budget for a Claude 4.5 agent in Managed Agents?**

*My agent runs on a Claude 4.5 model and I never enabled thinking. A teammate says it thinks anyway. If so, I assume I can raise or lower the budget somewhere?*

Your teammate is right, but the budget is out of your hands. With Claude 4.5 models, Managed Agents switches on manual thinking by itself. Manual thinking means that Claude reasons against a token budget before answering. Managed Agents fixes that budget, and developers cannot change it.

Choosing your own number requires the Messages API, where extended thinking takes a `budget_tokens` value on supported models such as Claude Opus 4.5 and Claude Haiku 4.5. Within Managed Agents, the setting to use instead is effort on the agent's model.